Claude Opus 5.6 carries a 30-day data retention requirement, which is lifted only if your organization qualifies to use the model with Zero Data Retention (ZDR). Organizations eligible for Enterprise Frontier Safeguards (EFS), the beta ZDR offering built on customer-owned storage, can use EFS for this model. An organization with a Legacy ZDR arrangement might not need EFS, and should check whether it can use Claude Opus 5.6 under Legacy ZDR.